**Allowed hosts overlap between Google Cloud connections in Claude Tag**

**Allowed hosts** entries can't overlap between two Google Cloud connections in the same Claude Tag bundle, the set of connections an admin attaches to Slack channels. No two of them may cover the same host, whatever their providers or service accounts. A wildcard such as `*.googleapis.com` covers every subdomain but not `googleapis.com` itself. The same provider can be connected again with different hosts, or in another bundle.